**Severity levels in `/code-review`**

`/code-review` in Claude Code gives findings one of three severities, listed here from most to least severe. Important is a bug that should be fixed before merging, because the reviewed change adds it or makes it worse. Pre-existing is a bug already in the codebase that the change leaves as it was. Nit is a minor issue worth fixing: code that breaks a `CLAUDE.md` rule, or a bug that harms nobody, such as a misleading log message.